**Is there a Claude plugin that helps a coding agent with SAP theming? I keep pasting SAP Help pages into the chat by hand.**

Yes. The Claude plugin marketplace lists a plugin called UI Theme Designer, at claude.com/marketplace/plugins/ui-theme-designer. Its listing describes it as a general plugin for coding agents that work with two bodies of material. The first is the set of SAP Help pages for UI theme designer. The second is the SAP Design System, including SAP Fiori design tokens. If your theming questions come from either the UI theme designer help pages or the design system and its Fiori tokens, they fall within the plugin's stated scope.